**What Claude Managed Agents takes over from a Messages API loop**

An agent loop is code that calls the model repeatedly until a task is finished. On the Messages API, a developer writes it by hand: call `client.messages.create()` in Python (`POST /v1/messages` over HTTP), run whatever tools the model requests, append the results to the conversation, and call again. Claude Managed Agents, a beta product that uses the beta header `managed-agents-2026-04-01`, replaces most of that code with managed infrastructure. Four responsibilities move from your program to the session, the stateful resource in which the agent works.

The first is memory of the conversation. A hand-written loop owns the history array and passes it back on each turn. A session keeps the history on the server, and the client only sends and receives events.

Tool dispatch is the second. The loop walks through `tool_use` content blocks, executes each tool and returns `tool_result` messages. In Managed Agents, built-in tools execute automatically inside the sandbox, and only custom tools still involve your code.

Third is the execution environment. With a Messages API loop, you provision a sandbox yourself to run code that the agent generates. The session sandbox in Managed Agents covers code execution, file operations and bash.

The last is the decision to stop. A loop contains its own exit test, such as breaking when `response.stop_reason == "end_turn"`. A session announces the same moment by emitting a `session.status_idle` event once the agent has nothing more to do.